**When you skip adding your company's private marketplace**

Adding a private plugin marketplace to Claude Code, meaning a plugin catalog in a repository that requires credentials, is ordinarily something you do with `/plugin marketplace add` or `claude plugin marketplace add`. There is an exception in which the step isn't yours. Your organization may have already registered that marketplace for you, and then no add command is needed from you. The mechanism an organization uses for that registration is managed settings.